**Q: What do I subclass for a virtual mic in the Zoom Video SDK for Windows, and which methods need overriding?**

Inherit from `IZoomVideoSDKVirtualAudioMic` and override its four callbacks. The Zoom plugin in Anthropic's knowledge-work-plugins repository does this in a C++ class called `VirtualMic`. Its header includes `zoom_video_sdk_interface.h` and uses the `USING_ZOOM_VIDEO_SDK_NAMESPACE` macro. Trimmed to the relevant lines, the declaration looks like this:

```cpp
#include "zoom_video_sdk_interface.h"

USING_ZOOM_VIDEO_SDK_NAMESPACE

class VirtualMic : public IZoomVideoSDKVirtualAudioMic {
public:
    void onMicInitialize(IZoomVideoSDKAudioSender* sender) override;
    void onMicStartSend() override;
    void onMicStopSend() override;
    void onMicUninitialized() override;
};
```

The four callbacks cover initialization, the start of sending, the end of sending and uninitialization. Only `onMicInitialize` takes an argument, a pointer to the `IZoomVideoSDKAudioSender` used to send the audio.